The `active` status remains a condition after onboarding ends for a customer who applied directly to Anthropic for Enterprise Frontier Safeguards (EFS). On Claude Platform, the platform continues to check the `storage`, `cmek` and `human_review_exemption` features on the customer's user profile, and it uses EFS for that customer only while those three stay `active`. Ending EFS is done by moving the customer's traffic.